`cache_control` can sit in two positions in a Claude Messages API request, and the position selects the prompt caching mode. As a single top-level field of the request, it enables automatic caching, in which the system applies the cache breakpoint (the point where the cached prompt prefix ends) to the last cacheable block. Attached directly to individual content blocks, the same field creates explicit cache breakpoints, which give fine-grained control over exactly what gets cached.